Up to 500 sessions fit in one response, or 100 if no size is requested, when listing Claude Enterprise sessions from users' machines with the Compliance API's `GET /v1/compliance/apps/sessions/local`; `limit` sets that size. The most recent `created_at` comes first, and equal timestamps follow a fixed server-side order. Movement through the results goes forward only. Since the response lacks `has_more`, the end is signaled by a `null` token, and each non-null token is passed back in the `page` query parameter. That token is `next_page`.